To keep a newsroom's research tool tidy, a developer adds a teardown step that files away each finished session and any agent untouched for a week, assuming they can be restored later.

In Claude Managed Agents they cannot. Archiving is permanent on every resource, and there is no unarchive. An archived agent, environment, session, vault or credential becomes read-only. An archived memory store blocks writes.

For the newsroom, archiving the rarely used election-research agent would mean no new session could reference it again. The developer removes `.archive()` from the teardown. It is not a routine cleanup call for a session or for a production agent, environment, vault or memory store. Code written on someone's behalf archives or deletes only when that person explicitly asks for it.